**A contracts tool built on the team's own playbook**

In-house legal teams that want contract work measured against their own negotiating positions, not a generic playbook, are the audience for one plugin in Anthropic's claude-for-legal repository on GitHub. A cold-start interview produces a practice profile for the team, and the workflows build on it: reviewing vendor agreements and SaaS subscriptions, triaging NDAs, tracking renewals, routing escalations and summarizing reviews for business stakeholders. This is the Commercial Counsel plugin, whose directory and command prefix are `commercial-legal`.